A patent attorney receives an invention description and must find out what was already published before she writes claims. Down the hall, a colleague wants to ask questions across a document set kept in a legal AI tool the firm already uses.

Anthropic's article "Claude for the legal industry" lists two MCP connectors, links between Claude and legal software, under legal AI assistants. Solve Intelligence addresses the patent work. It connects Claude to patent and non-patent literature, legal texts, SEP technical standards and the open web for prior-art search, claim mapping and patent drafting.

Harvey addresses the colleague's need if the documents sit in a Vault project. The connector brings Harvey's legal intelligence into Claude and supports general legal inquiries, analysis over Vault projects, and research questions for select knowledge sources.